**How to Run the Readiness Checkpoint for an Agent Use Case**

In the playbook that Anthropic's forward deployed engineering (FDE) team published in December 2026, a use case can be agent-shaped and valuable yet still not ready to build. The readiness checkpoint asks whether each of five items is in place or has a firm date, and a dedicated team is assigned only after that.

1. **Confirm systems and environments.** Name the source systems and APIs, confirm credentials and network paths, and secure a test environment that mirrors production. The purpose is that neither the MCP servers nor the prod environment is blocked later.
2. **Gather process knowledge.** Collect current standard operating procedures (SOPs), documented decision logic, and the edge cases that experienced people handle by instinct.
3. **Arrange data access.** Obtain read access to live production data, ideally with a way to snapshot it. The team can then build evals from snapshots of live systems rather than hand-picked historical cases, and can reach production shadow mode, where the agent runs alongside the team doing the work today, sooner.
4. **Line up the people.** The build needs a business DRI, the person with authority to settle disputed cases; subject matter experts (SMEs) with dedicated weekly time for review; an engineer who can build and deploy the connectors; an executive sponsor who can unblock; and teams ready to adopt the new ways of working. The FDE team warns that even a strong agent will have little impact if the organization is not ready to change its ways of working.
5. **Start security and compliance.** Identify the review path and begin it early enough to run in parallel with the build rather than at go-live.